**Linear plugin install count**

The Linear plugin, which connects Claude Code to Linear's issue tracking platform, showed 48,038 installs on its listing in the Claude plugin marketplace. That number was displayed in the Installs field of the page at claude.com/marketplace/plugins/linear, together with a link for viewing the plugin's source and a description of its issue tracking features.